**Okay, so my first request for our organization's invites worked and `has_more` came back `true`. What exactly do I send to get the rest? And can I go back a page afterwards?**

The List Invites response (`GET /v1/organizations/invites` in the Claude API) gives you the cursor for each direction. Its `last_id` field is the last ID in the `data` list, and passing it as `after_id` fetches the next page. Its `first_id` field is the first ID in `data`, and passing it as `before_id` fetches the previous page.

With the response's `last_id` stored in a shell variable named `LAST_ID`:

```bash
curl "https://api.anthropic.com/v1/organizations/invites?after_id=$LAST_ID" \
    -H 'anthropic-version: 2026-10-21' \
    -H "Authorization: Bearer $ANTHROPIC_API_KEY"
```

Repeat with each new `last_id` until `has_more` is `false`. Both ID fields can be null.